After moving a CI assistant's builds to the background, an engineer finds that input token counts run higher than the log text alone would explain, especially for logs with many lines.

The assistant uses async tools on the Claude Messages API. A running result is the immediate `tool_result` with `status: "running"`, and a late result is a further `tool_result` for the same call sent afterward. The API adds short text of its own to both kinds, and that text counts toward input tokens. In a late result, the API also adds one or two tokens for each line of the tool's output, so a 1,000-line build log gains 1,000 to 2,000 tokens from the per-line addition.

The application doesn't write or parse any of this text. The engineer only needs to include it in token estimates, counting the lines of output in late results.